**I've got four Claude Code conversations going on different tasks and keep losing track of which is which. Is naming them worth the bother, and how do I get back to one afterward?**

Parallel work is exactly where names help most. A descriptive name makes a session, Claude Code's saved conversation, easy to spot in the session picker, and it lets you resume that session by name. If you set the name through the CLI or from claude.ai, you can return with either command:

```bash
claude --resume auth-refactor
```

```text
/resume auth-refactor
```

The first runs from your shell, and the second runs inside an active session. One exception applies: a desktop-app session resumes in the desktop app.